# How to shorten what a Claude agent writes

Reducing output is worthwhile for two reasons. On Claude Haiku 5.5, Claude Sonnet 5.5, Claude Opus 5.5, Claude Fable 5.2 and Claude Fable 5.1, an output token is priced at five times an input token. In an agent loop the charge also repeats: a paragraph written on turn 2 is sent back as input on turn 3, turn 4 and every turn after.

**Step 1: find out what gets read.** If the consumer of the agent's answer uses a label and a reason, anything beyond that is paid for and ignored.

**Step 2: ask for that format in the prompt.** Anthropic ran a small bug-report triage agent on an earlier model under three final-answer instructions, three runs each, holding the model and tools constant. One line cost $0.49 USD per run, the original two lines $0.57 USD, and a memo with six headed sections $1.40 USD. Accuracy against the correct labels stayed between 78% and 85% for all three, within run-to-run noise. The memo looked more thorough and cost almost three times as much as the single line.

**Step 3: try lower effort.** The effort parameter sets how much the model thinks, calls tools and verifies its work. The model can see this setting, and lowering it usually means fewer generated tokens. Check accuracy on your own tasks, since effort trades cost against quality.

**Step 4: leave `max_tokens` out of it.** That cap on a single response is hidden from the model, so it cannot prompt a briefer style. Tightening it throws away the turns that needed the room, and those turns remain on the bill.